**Q: Turned off memory in Claude and my monthly recap vanished. So the old recaps are deleted now, right?**

They are hidden, not deleted. Claude's monthly recap, the overview of how you have been using Claude on Free, Pro, Max, and Ultra plans, only appears when memory is on. Switching memory off takes your stored recaps out of view and leaves them stored. To remove them, open the Reflect page, select "Delete stored reflections" at the bottom of the page, then select "Delete." You don't have to turn memory back on first, because that option works with memory on or off. On the web or Claude Desktop, Reflect is under **Settings > Wellbeing**, or at **Settings > Reflect** in the older Settings layout.